**Q: I assumed that if a merchant asks for a price move beyond the cap, the commerce-builder evals want the agent to quietly trim it to the limit and apply it. Correct?**

That is mistaken on both counts. For the `pricing-promotions` merchant flow, the `/add-commerce-flow` command of the commerce-builder plugin (repository anthropics/commerce-agents) says evals should pin that a move past the cap is refused, with the refusal naming the cap. They should also pin that a staging turn never calls `apply_change`, the base tool that applies a staged change. The `inventory-operations` flow has its own pair of behaviors to pin: a restock is staged with a quantity, and a discarded change stays discarded.